Automation Anywhere Code, a plugin in the Claude marketplace, lists several kinds of things that it builds in Automation Anywhere. The first is Processes, which cover forms, approvals, decisions and AI agent steps, and which call API Tasks and TaskBots for Windows/macOS. Beyond Processes, the listing names AI Skills, AI Agents, Document Automation and schedules.